Only the Claude API's own response settles whether preserved thinking holds in a routed conversation where every model has a separate system prompt. Comparing requests offline can err both ways there. A pair marked as broken may be accepted, and a pair marked as clean may be rejected when its thinking blocks are replayed. For per-model prompts, treat the diff of a request pair as a lead to verify with the API.